The `/client-comms-log` skill of the legal-clinic plugin, found in Anthropic's anthropics/claude-for-legal repository, describes three occasions for its use: logging a call or a client email, reviewing a communication log, and answering the question "what did we tell [client] last time". The skill also works alongside two other skills of the same plugin for law school clinics, `/client-letter` and `/status client`.